**Q: Is there a way to tell Auto mode in Claude Desktop what our company trusts, and to hard-block certain actions?**

There is a setting for the first part, with a caveat on the second. Claude Desktop v6.28899.2 (2026-11-19) added `autoModeRules` for third-party deployments. It tells Auto mode in Cowork and Code what your organization trusts and what to block or allow. A model applies these rules, so a block isn't guaranteed and shouldn't be treated as a hard stop.

Two details matter when you write the value. Start each list with `$defaults` if you want to keep the built-in rules. Also check the value carefully, because a malformed one turns Auto mode off until you fix it.